The tres-invoice-bill-matching skill in the TRES Finance plugin for Claude Code tells Claude always to ask for the transaction date, or an approximate date range, when the user has given no transaction hash. Claude should also offer: "If you happen to have the tx hash, paste it now — it pins the match exactly." The skill's reason is that ledger volume is high and date is the single most useful filter for narrowing candidates. It notes that date matters in both directions, transaction to bill and bill to transaction.